No retroactive discount exists for a retry of a refused Claude request that has already been served at the normal price. A rejection works out differently: when the API turns the retry away, there is nothing to pay for it. Both rules belong to fallback credit, the Claude Platform beta that otherwise bills a refused request's cached tokens at the cache read price of the model handling the retry.